**Q: After I set up a tunnel with the Claude API, how does it decide which MCP server URLs go through that tunnel? Is there a list I register them on?**

Routing follows the hostname. The `BetaTunnel` object returned by `POST /v1/tunnels` has a `domain` field, which holds the hostname Anthropic assigned to that tunnel. An MCP server URL whose host is a subdomain of that `domain` value is routed through the tunnel. So read `domain` from the response and use server URLs whose host sits under it.

A new tunnel rejects MCP traffic until at least one CA certificate is added, regardless of the URL. The Tunnels API is in research preview and requires the `anthropic-beta: mcp-tunnels-2026-06-22` header.